**Q: If I enable trace export in Claude Desktop on third-party (3P), do traces need their own endpoint? And will prompt text start appearing in the spans?**

Traces (beta, turned on with `otlpTracesEnabled`) need no separate address. They use the same `otlpEndpoint` and `otlpProtocol` as the rest of the OpenTelemetry export. That includes the gRPC fallbacks, the cases where Claude tab sessions send `http/protobuf` although `otlpProtocol` is `grpc`.

Span and span-event content follows the same `otlpContentCapture` categories as events, such as `userPrompts` or `toolDetails`. With no categories enabled, traces carry metadata only: timing, tool names, durations, and token counts.